**Usage tab: period, export, and data freshness**

The **Usage** tab for a published plugin in the Claude directory developer portal covers a period that the developer chooses, with a maximum of 90 days, and its figures can be exported as CSV. Computation happens once a day in UTC, and the tab displays the date the data runs through. Before any usage is recorded for the plugin, the tab carries a **Preview** mark and shows sample numbers.